Troubleshooting for platforms that offer Enterprise Frontier Safeguards (EFS) to customers deals with problems that include refused changes, missing controls, and error codes. Some error codes appear during everyday customer management. Registering an organization webhook endpoint, a capability limited to Claude Platform, can return a 403 or 404 error, and webhook registration fixes exist for that case. A 404 means something else when the platform retrieves the user profile named in a status change event: there it shows that the profile was deleted.